**Q: I was changing a domain entry, not a credential, so why did the Claude Tag API return `credential_host_restricted`?**

The code also applies to domain entries, the entries in a Bundle that allow or block requests to hosts. In the Claude Tag API (beta, Claude Enterprise organizations only), that version has status `400` and a message that starts with `match.hosts:`.

```text
match.hosts: a network rule of the organization that this API cannot change blocks requests to a host
```

It means that you tried to allow a host that your organization blocks, and the blocking entry is one that the API can't change. Two examples are a read-only entry and an entry in a Bundle that the API can't change.